# Briefing: known problems in the Zoom RTMS SDK

The partner-built Zoom plugin in Anthropic's knowledge-work-plugins repository includes a troubleshooting guide for RTMS, Zoom's interface for streaming meeting media to an app. Five of its entries concern the SDK client library and where it runs.

**Platforms.** The guide lists darwin-arm64 (Apple Silicon) and linux-x64 as supported. Windows, darwin-x64 (Intel Mac) and linux-arm64 are not yet supported, and installation fails there. A manual WebSocket implementation is the workaround.

**Crashes.** Segmentation faults are attributed to Node.js releases older than 20.3.0. The remedy is an upgrade followed by a clean reinstall:

```bash
nvm install 24
nvm use 24
npm cache clean --force
rm -rf node_modules package-lock.json
npm install
```

**Ignored video settings.** Because of an SDK bug, `setVideoParams` has no effect when it comes after `setAudioParams`. Calling `setVideoParams` first, `setAudioParams` second and `client.join(payload)` last avoids the problem.

**Join errors.** An "Invalid status" error from `client.join(payload)` indicates that the SDK has not finished cleaning up a previous session. The suggested response is to catch the error and attempt the join again after a pause, which is 2 seconds in the guide's example.

**Missing speaker identity.** With AUDIO_MIXED_STREAM, all audio is combined, and the metadata passed to `onAudioData` carries no speaker userId. An app can keep the mixed stream and learn who is speaking from `client.onActiveSpeakerEvent((timestamp, userId, userName) => ...)`, or it can move to AUDIO_MULTI_STREAMS, which gives per-participant streams:

```javascript
client.setAudioParams({
  dataOpt: 2  // Per-participant streams
});
```